The `call-list` skill in Anthropic's Small Business plugin does not score leads itself. It instructs Claude to run the `lead-triage` skill workflow for the pull and the scoring, and not to rebuild any of it. `lead-triage` owns the HubSpot field list, the four-dimension model, the note-body urgency fetch, the flat-score guard and the enrichment leg. After scoring, `call-list` pulls email threads from Mail for each surviving lead, the last 3 emails per contact, as material for talking points.